Two beta values, `user-profiles-2026-09-04` and `google-managed-data-controls-2026-09-01`, are joined by a comma in the `anthropic-beta` header of the sample call that updates a user profile's encryption key and bucket settings for Claude on Google Cloud's Agent Platform. That call also sends `anthropic-version: 2026-10-21`, `Content-Type: application/json` and `Authorization: Bearer $ANTHROPIC_API_KEY`. An `anthropic-workspace-id` header may be added and is optional. The operation these headers accompany is the Claude API's beta Update Google-Managed Data Controls endpoint.